An admin on Claude Enterprise who wants members' feedback in a spreadsheet can export it there. One who wants to follow answers as they come in can watch the survey page, where each response shows up on arrival. Both options belong to in-app surveys, the feedback feature that Anthropic announced as generally available in an article dated October 28, 2026.